**I'm reviewing the VideoDB connector before adding it to Claude. What are the stream, event, collection and index tools actually called?**

On the VideoDB connector's Claude marketplace listing, four tools carry `rtstream` in their names: `connect_rtstream`, `create_rtstream_index`, `create_rtstream_alert` and `export_rtstream_recording`. There is also `create_event`. For collections and indexes, the list includes `create_collection`, `create_index` and `aggregate_index`. Note that `create_index` and `create_rtstream_index` are two separate entries. The listing gives these as tool names, alongside a described capability for monitoring live video through RTSP feeds, RTSP being a protocol for live video streams.